Hana is learning web development and uses Claude Code in VS Code. She asks where to sign in to Claude, and the reply shows the address as plain text rather than a link that opens her browser. She wonders whether the chat panel failed to render it.

The panel is working as intended. Claude Code 2.1.319 (November 6, 2026) changed VS Code so that links in Claude's replies that point at Claude sign-in, connector or API addresses show as text with the address, instead of opening in the browser.

The change was specific to VS Code and to those three kinds of address. Because the address is written out, Hana can read where it leads and, if she wants to go there, copy it into her browser herself.